Whom should a developer ask for a Compliance API key? For full access, including chats and files, the request goes to the primary owner or to an organization owner, who works in claude.ai and produces a Compliance Access Key. For Activity Feed access, it goes to an organization admin, who works in Claude Console and produces a Console Admin API key while the Compliance API is enabled. A standalone Claude Console organization, with no parent organization, can't create the claude.ai key type.